**When I send past turns back to the Anthropic API, how does Claude tell which lines were mine and which were its own? Do I paste everything into one big string?**

Use separate entries. In Python, each message in the list you send to the Anthropic API is a dictionary with two keys: `role`, which says who spoke, and `content`, which holds the text. Your user's messages take the role `"user"`, and Claude's earlier replies take the role `"assistant"`:

```python
{"role": "user", "content": text}
{"role": "assistant", "content": text}
```

Here `text` is the string for that turn. Append one dictionary per turn as the conversation goes, then pass the whole list with each request, since the API keeps no history of its own.